Claude Desktop, when used with Claude for Government, asks the user to sign in again after their session in the app has ended from inactivity. The length of the inactivity period is set by the user's agency. Once that much idle time has passed, the session ends and the app shows its request to sign in again.